**`skills-ref`**

`skills-ref` is the reference tool that checks a skill's frontmatter, the YAML metadata at the top of `SKILL.md`, against the Agent Skills specification that custom Claude skills follow. It doesn't come preinstalled. To get it, clone the `agentskills/agentskills` repository from GitHub and install the tool into a Python virtual environment, following the instructions in its README. That installation places `skills-ref` on your `PATH` while the virtual environment is active.